Anything that helps founders shortcut company-building firsts is worth sharing openly, in the view of Jackie Vullinghs, Partner at the venture fund Airtree. Acting on that idea, the firm took the course it had used internally to onboard staff to Claude Cowork and made it available for any team. The course was released through Airtree's Open Source VC library.